**`organization_id`: format depends on the response**

On Activity Feed, chat, and project records in the Claude Compliance API, `organization_id` names the organization with an `org_` prefix, the form most other Anthropic APIs use. Chat and project records mark the field as deprecated, and `organization_uuid` replaces it there. The Effective organization settings response is the exception: its `organization_id` is the bare UUID, equal to the `uuid` from List organizations, with no prefix.